**Worked example: finding the subagent stall timeout in Claude Code**

A Python Agent SDK application leaves `CLAUDE_ASYNC_AGENT_STALL_TIMEOUT_MS` unset. How long can a subagent go without a stream event before Claude Code treats it as stalled? On v2.1.257 or later, the answer depends on the stream watchdog, which aborts a request whose headers have arrived but whose body has stopped streaming. That watchdog is active by default on every provider.

| Setting in `ClaudeAgentOptions.env` | Stream idle timeout | Default stall timeout |
| :- | :- | :- |
| Nothing set | `300000` | `600000` |
| `CLAUDE_STREAM_IDLE_TIMEOUT_MS` = `"600000"` | `600000` | `900000` |
| `CLAUDE_STREAM_IDLE_TIMEOUT_MS` = `"60000"` | `300000` | `600000` |
| `CLAUDE_ENABLE_STREAM_WATCHDOG` = `"0"` | disabled | `600000` |

The first three rows add 5 minutes (300000 ms) to the idle timeout. In the third row the requested value falls below the minimum, so it is clamped to `300000`. In the last row the stream watchdog is off and the default is a fixed `600000`. Before v2.1.257, all four rows would have ended in `600000`.

Take the second row. Every stream event resets the stall timer, so a subagent that keeps producing events does not trip it. After 900000 ms with no event, Claude Code aborts the subagent and reports the stall to its parent. A background subagent's task is also marked failed, with any partial result attached.

A third variable has a similar name and a separate job. `CLAUDE_CODE_RETRY_WATCHDOG=1` is meant for unattended runs that must outlast longer outages, and it keeps Claude Code retrying transient capacity errors. With it set on v2.1.199 or later, the cap of `15` on `CLAUDE_CODE_MAX_RETRIES` no longer holds, and other transient errors default to `300` retries.